**I assumed the chdb-sql skill in Claude's ClickHouse Best Practices plugin only queries ClickHouse Cloud. Is that so?**

No, its scope is wider than that. According to its description in the Claude marketplace, `chdb-sql` is meant for when a user wants to run SQL, and analytical SQL in particular, against several kinds of location. It names local files in parquet, csv or json format, along with URLs and S3 paths. It also covers remote databases, where ClickHouse Cloud is one entry among several: Postgres, MySQL, MongoDB, Iceberg and Delta Lake appear in the same list. An analytical query over a csv file on your machine fits the skill's stated purpose just as a query against a remote Postgres database does.